A developer is building a research assistant for a recruiting agency on Claude Managed Agents. The agent reads résumés and web pages written by strangers, and it needs a key for the agency's applicant system. She worries that hidden text in a page could talk the agent into printing the key.

Vaults fit this worry. A vault is the Managed Agents credential store, run by Anthropic. Credentials kept there are never placed in the sandbox, the container where the agent's code runs. Anthropic-side proxies add them after a request has left the sandbox. This boundary is deliberate: code in the sandbox, including scripts the agent writes, cannot read a vaulted credential, even under prompt injection.

One exception remains. A service can send the credential back in its response. She stores the key in a vault, attaches it with `vault_ids` when creating the session, and allows only hosts she trusts.